**Using context for a warning**

The `context` field of a Claude API document block can carry a warning about that document. The Claude Cookbook's Python citations example, which uses `claude-sonnet-5-5`, does this for a loyalty program article (`article_text` below):

```python
document = {
    "type": "document",
    "source": {"type": "text", "media_type": "text/plain", "data": article_text},
    "title": "Loyalty Program Details",
    "context": "WARNING: This article has not been updated in 12 months. Content may be out of date. Be sure to inform the user this content may be incorrect after providing guidance.",
    "citations": {"enabled": True},
}
```

Claude can use the warning to inform its response, but the warning itself is not cited, because context content is unavailable for citation.